Ingrid, a freelance translator on Claude Max, wanted a deep, cited look at how publishers in three countries pay for literary translation. She switched on the multi-search mode and saw the blue indicator at the bottom of the chat. The reply came back short, though, with no sign that Claude had investigated anything.

She had enabled Research, the feature on the Pro, Max, Team and Enterprise plans in which Claude runs multiple searches that build on each other. When Research is enabled and Claude does not seem to be researching, the remedy is to steer it with a direct prompt that begins "Claude, please use the research tool to…"

Ingrid writes:

```
Claude, please use the research tool to compare how publishers in Norway, Germany and Spain pay literary translators.
```

Web search must also be turned on, since Research needs it to function.